**Q: Under what conditions does a Claude tier leave the cost-search grid and become the "extension" above it?**

Two tests must both go against it, so that the evidence is overdetermined.

The price test compares the tier's low-effort cell with the medium-effort cell of the next tier down. The tier fails only if no projection within the documented error band brings its low cell in under that medium cell.

The token-economy test asks whether any measured or reported evidence suggests that the tier, by spending fewer tokens per task, closes that gap in this workload's regime. The tier fails only if there is none.

A tier that survives either test remains in the model × effort grid. One that fails both moves to the above-grid extension, outside the grid that the walk searches.